**Connecting a Claude chatbot to a company's own customer and order data**

Access to a customer database or an order management system comes from the developer's own functions in the design shown by the Claude Cookbook customer service agent recipe of April 3, 2024. Claude, called through the Claude API, asks for a lookup or a cancellation, and the developer's Python code carries it out. The recipe has no real data, so its functions simulate answers from hard-coded values such as customers C1 and C2 and orders O1 and O2; real-world versions would talk to the actual systems. Tools that work this way are called client-side tools.